**Per-tool and default settings for an MCP toolset in the beta Messages API**

Tools in an MCP toolset can be configured at two levels in the Claude Platform's beta Messages API: as a default for the toolset's tools, or for one particular tool. Either level accepts two booleans, `enabled` and `defer_loading`, and neither is required. The default-level settings belong to `BetaMCPToolDefaultConfig`, while the settings for a single tool belong to `BetaMCPToolConfig`. An object with both fields filled in looks like this:

```json
{
  "enabled": true,
  "defer_loading": false
}
```